# Progressive Disclosure in Agent Skills

An Agent Skill gives Claude instructions through a file named `SKILL.md`. In its simplest form that file is the whole Skill: YAML frontmatter holding `name` and `description` between `---` lines, followed by a markdown body of instructions.

Progressive disclosure is the practice of revealing detail in stages. `SKILL.md` acts as an overview, much like the table of contents in an onboarding guide, and sends Claude to fuller material when a task calls for it. A growing Skill bundles additional files and refers to them by relative path, with a sentence such as "If you need to fill out a PDF form, read ./forms.md and follow its instructions." Claude loads such a file only if it is needed.

Size tells an author when to make this move. For optimal performance the `SKILL.md` body should remain below 500 lines, and content belongs in separate files once that limit draws near.

A fully developed `pdf/` Skill directory shows how loading differs by file:

| Path | Purpose | How Claude uses it |
|---|---|---|
| `SKILL.md` | Main instructions | Loaded when the Skill is triggered |
| `FORMS.md` | Form-filling guide | Loaded as needed |
| `reference.md` | API reference | Loaded as needed |
| `examples.md` | Usage examples | Loaded as needed |
| `scripts/analyze_form.py` | Utility script | Run, not loaded |

The `scripts/` folder also holds `fill_form.py` for filling forms and `validate.py` for validation. The distinction in the last row matters for context: a utility script like `analyze_form.py` is executed rather than read into the context window.